Pricing for the Claude API code execution tool depends on the other tools in the request. If web search (`web_search_20260209` or later) or web fetch (`web_fetch_20260209` or later) is included, code execution adds no charge beyond standard token costs. The waiver applies to code that Claude runs directly and to the code behind dynamic filtering, the step in which Claude filters web results before they reach the context window. With neither tool present, standard code execution pricing applies.